What went wrong, how to repeat it and the evidence for it: these are the details that accompany every failed case when a user reads the findings of a test run. The Claude marketplace listing attributes this reporting to Qlane, the connector that runs an app and tests it in a real browser.